**Test setup** and Anthropic's daily check both fail on a customer-owned Amazon S3 bucket for Enterprise Frontier Safeguards (EFS, in beta) if S3 Object Lock is turned on, or if someone adds a lifecycle rule that expires or archives objects. Avoid both changes. The only way you should alter the bucket's lifecycle rules is by setting `ReviewExpiryDays`.